**I've got Microsoft's numbers, but I also want to know who it competes with and who its big customers are. Can Claude dig that up?**

It can, through the S&P Global integration, which may require a separate subscription or API key from S&P Global. Ask Claude to identify competitors from SEC filings, retrieve their growth and margins, and pull the company's business relationships:

```
Using S&P Global data, identify Microsoft's main competitors from SEC filings and retrieve their revenue growth and operating margins for comparison. Also pull Microsoft's key business relationships including major customers and strategic partners.
```

The competitor figures give you a peer benchmark, and the relationship data can later be used to flag customer concentration risks.